Flight-school instructors want lesson debriefs turned into tidy notes, and the Java team building the tool has AWS credentials but no idea how to aim Anthropic's Java client at Amazon Bedrock. They also want the Claude Opus 4.6 traffic routed through US regions.

The Java SDK switches to Bedrock's `bedrock-runtime` endpoint through a backend. `BedrockBackend.fromEnv()` uses the default AWS credential provider chain, and the `us.` model prefix selects the US regional endpoint, reached from a covered region such as `us-west-2`:

```java
import com.anthropic.bedrock.backends.BedrockBackend;
import com.anthropic.client.AnthropicClient;
import com.anthropic.client.okhttp.AnthropicOkHttpClient;
import com.anthropic.models.messages.MessageCreateParams;

void main() {
    AnthropicClient client = AnthropicOkHttpClient.builder()
        .backend(BedrockBackend.fromEnv())
        .build();

    var message = client.messages().create(
        MessageCreateParams.builder()
            .model("us.anthropic.claude-opus-4-6-v1")
            .maxTokens(256)
            .addUserMessage("Tidy this debrief: late flare on landing 3")
            .build()
    );
}
```

Hold the SDK at the last major version before API version `2026-10-21`. On Bedrock, that newer default can cause a 400 error with models numbered 4.6 or lower.